A legal-tech team builds a contract review tool that reads whole deal folders at once. Their folders are long, the reviews they generate are long, and the product is deployed on several clouds.

Claude Opus 4.8 (model ID `claude-opus-4-8`), launched May 28, 2026, fits these constraints. It supports a 1M token context window by default on the Claude API, Amazon Bedrock, Google Cloud, and Microsoft Foundry, so the large window is available on each of those four platforms. Its maximum output is 128k tokens.

A team moving from Claude Opus 4.7 gets the same set of tools and platform features on Claude Opus 4.8. Task budgets, the advisor tool, and computer use all support it. For scanned contract pages, Claude Opus 4.8 accepts high-resolution image input up to 2,576 pixels on the long edge, the same limit as Claude Opus 4.7.